**A saved Sentry credential is not proof of access**

Finishing Sentry's OAuth consent and seeing the credential saved to the Managed Agents vault says nothing about whether the org will accept the token, since both steps succeed either way. Anthropic's Sentry triage quickstart tries to surface a rejection early, in the cases where a probe is able to detect it. Immediately after the credential is created, its `oauth_setup.py` script runs `mcp-oauth-validate`.